Approval and a link leave one task open for Cyber Verification Program users who call Claude in the cloud: access levels are switched on per account. Do this for every AWS account or Google Cloud project that you've linked to Anthropic and that needs them. The Verification Portal may want billing details before you proceed, the result may not reach the account right away, and the steps differ on some platforms if you have Enterprise Frontier Safeguards (EFS). The place to do it is **Access on linked accounts**, on the program's portal page.